**When I retrieve an API key through Anthropic's Admin API, is `created_by` just a user ID string?**

It is an object in the example response. The Retrieve API Key endpoint, `GET /v1/organizations/api_keys/{api_key_id}`, returns an `APIKey` object whose example `created_by` value has two fields, an `id` and a `type`:

```json
"created_by": {
  "id": "user_01WxYzAbCdEfGhJkMnPqRsTu",
  "type": "user"
}
```

To get the identifier from a response shaped like this, read the `id` inside `created_by`, which here is `user_01WxYzAbCdEfGhJkMnPqRsTu`. The nested `type` of `"user"` is separate from the top-level `type` of the `APIKey` object, which is `"api_key"`. Calling the endpoint requires an Admin API key.